`settings={"enabled": False}` turns Claude off in a single Slack channel when passed to a channel update in the Claude Tag API, a beta that only Claude Enterprise organizations can use. C# and Go name the field `Enabled`. Every other setting on the channel keeps its value, and the response reports what was stored.

```python
client = anthropic.Anthropic()

channel = client.beta.organization.claude_tag.slack_channels.update(
    "slch_011CZkZmRt4vNq8sHbYw2KdX",
    settings={"enabled": False},
)

print(channel.settings.enabled)
```

The first argument in this Python call is the channel's `slch_` ID.